**Acting after `PreToolUse` hooks in a Claude Code mod**

A Claude Code mod sometimes needs to weigh in on a tool call at a point where the `PreToolUse` hooks have already given their decisions. The event with that timing is `tool.check`, which Claude Code fires after those hooks finish. Coming later does not grant the final word in every case: some permission rules and some `PreToolUse` decisions stay in force even when the mod's `tool.check` hook responds with `allow`.